In the Python SDK, `betas=["compact-2026-09-04"]` sends the header that compaction and preserved thinking requires on the Messages API. The feature is in beta and limited to select Claude models, such as Claude Fable 5.1. It lets thinking blocks stay valid in kept turns, meaning turns placed after the compaction block that the API writes as a summary. Here `history` holds the conversation, and only its first two messages are summarized:

```python
summary = client.beta.messages.create(
    model="claude-fable-5-1",
    max_tokens=16000,
    betas=["compact-2026-09-04"],
    thinking={"type": "adaptive"},
    messages=history[:2],
    compaction={"type": "summarize"},
)
```